The Compliance API, used to read records for audits, belongs to a set of Claude features that are enabled at the parent organization. The parent, which a company with Claude Enterprise normally has, holds linked Claude Console and Claude Enterprise organizations. An administrator turns the Compliance API on once for the parent, and it applies to every linked organization from there.